An agent loop on the Claude API should be getting the bulk of its input from the prompt cache. If uncached input (`input_tokens`) and cache writes (`cache_creation_input_tokens`) together far outweigh the reads, confirm that caching is actually in effect and look for a prefix that changes from one request to the next. The `usage` field that reports the reads for this comparison is `cache_read_input_tokens`.